# Briefing: what ships with the plugin-settings skill

The plugin-settings skill is one of seven skills in the plugin-dev toolkit for building Claude Code plugins, published in the `anthropics/claude-plugins-official` repository. It documents how a plugin stores per-project configuration in a `.local.md` file made of YAML frontmatter and a markdown body. Seven supporting files in three directories accompany its main document.

**Reference reading.** Two files in `references/` give detailed implementation patterns. `references/parsing-techniques.md` is a complete guide to parsing YAML frontmatter and markdown bodies. `references/real-world-examples.md` is a deep dive into two implementations, multi-agent-swarm and ralph-loop.

**Working examples.** The `examples/` directory holds three files:

- `read-settings-hook.sh` is a hook that reads and uses settings.
- `create-settings-command.md` is a command that creates a settings file.
- `example-settings.md` is a template settings file.

**Utility scripts.** The `scripts/` directory contains two development tools. `validate-settings.sh` validates the structure of a settings file, and `parse-frontmatter.sh` extracts frontmatter fields.

**One of the plugins studied.** The ralph-loop plugin, which the skill presents as a real-world use of the pattern, stores the state of its loop in `.claude/ralph-loop.local.md`. The frontmatter of that file has the fields `iteration`, `max_iterations` and `completion_promise`. In the skill's sample they are set to `1`, `10` and `"All tests passing and build successful"`. The task prompt is written in the markdown body, and the sample prompt asks for all the linting errors in the project to be fixed, with tests passing after each fix.